`inferenceCredentialHelper` is the Claude Desktop on 3P configuration key that names a credential helper: an executable that fetches a short-lived credential at runtime. In a deployment that uses Anthropic's Claude API as its inference provider (`inferenceProvider` set to `anthropic`), the helper is the option meant for places where static API keys aren't permitted. It is one of three credentials for that provider, alongside Claude Console sign-in and a static key in `inferenceAnthropicApiKey`.